**Lecture notes: decisions an Agent Skill author should not leave open**

An Agent Skill gives Claude instructions in `SKILL.md`, metadata fields called `name` and `description`, and optionally scripts. Three authoring rules for Claude Platform share one idea: say what is known, along with the condition or reason behind it.

*When does the Skill apply?* Claude weighs `name` and `description` in determining whether to trigger the Skill for the current task, so these two fields are particularly critical. They need to answer two questions clearly, what the Skill does and when it should be used. A description that covers only the first leaves half the job undone.

*Which library?* Offering too many options is one of two named anti-patterns, the other being Windows-style file paths. For PDF work, reciting pypdf, pdfplumber, PyMuPDF, pdf2image and others is confusing. A better instruction sets pdfplumber as the default for text extraction (`import pdfplumber`) and supplies an escape hatch: pdf2image with pytesseract for scanned PDFs requiring OCR. Multiple approaches belong in a Skill only when they are necessary.

*Which value?* Compare two Python fragments.

```python
TIMEOUT = 47  # Why 47?
RETRIES = 5  # Why 5?
```

```python
# HTTP requests typically complete within 30 seconds
# Longer timeout accounts for slow connections
REQUEST_TIMEOUT = 30

# Three retries balances reliability versus speed
# Most intermittent failures resolve by the second retry
MAX_RETRIES = 3
```

The first pair are "voodoo constants", a term tied to Ousterhout's law, and they carry no rationale. An author who doesn't know the right value leaves it unclear how Claude could determine one. The second pair record their justification beside the number.

*Discussion prompt:* take a Skill you maintain and mark each place where it lists alternatives or sets a number without stating why.